Amélie wants her bureau's telemetry records tagged with the full name of her unit, a long French title with many spaces and accented letters. She counts the characters, gets about 200, and still can't save the label.

She is editing "Telemetry resource attributes" in Claude for Government, found under Config > Compliance and telemetry, which adds an administrator's own labels to telemetry records. In a breaking change, release 2026.09.02.1 made the setting refuse any value longer than 255 bytes. The limit is measured in bytes, and a space or an accented letter counts as three or more bytes, so a 200-character title can exceed it.

Amélie can shorten the value or cut down its spaces and accents until it fits within 255 bytes. Values saved before that release are checked only when the setting is next changed, so an older, longer value may be refused during her edit.